**Trying to erase one Claude Tag thread**

An admin who wants to erase the transcript of one Slack thread will find no control for it in Claude Tag, and removing a memory file leaves transcripts in place. Deletion happens at a larger size, by disconnecting a workspace or removing a channel's scope. The decision that matters comes earlier: choosing what Claude can reach. All of this follows from the retention of Claude Tag, Claude's Slack product for Team and Enterprise plans, which keeps both session transcripts and channel memory.